**Skills versus CLAUDE.md in Claude Code**

Skills and CLAUDE.md files in Claude Code differ in scope. CLAUDE.md files are always loaded and shape every interaction. A skill, a reusable workflow kept in `.claude/skills/`, is loaded on demand, either because someone invoked it explicitly or because Claude matched the current task to the skill's description field. That loading behavior makes skills the right place for workflows that should be available but not applied to every prompt.